**One product, two labels**

A single product can use Claude for a fixed recap on one screen and an open chat on another. The recap's limits don't carry over to the chat, where customers still write free-form requests and receive open-ended answers. Claude Platform handles this by classifying every offering on its own, so the recap is labeled non-promptable and the chat is labeled promptable within the same product.